**Q: I assumed that once our company approves Claude's Microsoft 365 connector, Claude can see every SharePoint site and mailbox we have. Is that how it works?**

It isn't. All access through the Microsoft 365 connector is delegated, which means Claude acts on behalf of the person who connected their account. Claude can read or change only what that person's Microsoft 365 account can already read or change.

If your account can't open a particular SharePoint document, Claude can't open it for you either. The same limit applies to changes: a file that your account has no right to edit stays out of Claude's reach for editing. Two coworkers with different Microsoft 365 permissions therefore give Claude access to different content.